**Describing an elicitation form with Python types**

To ask a user for several fields at once from a fastmcp tool, a developer can describe the form as a dataclass, a TypedDict or a Pydantic BaseModel, provided the structure is flat. A single value needs only a primitive type, and a list of strings such as `["red", "green", "blue"]` turns into an enum. Anthropic's `build-mcp-server` skill shows all of these being accepted by the `response_type` shorthand of `ctx.elicit()`.

```python
@dataclass
class ContactInfo:
    name: str
    email: str
await ctx.elicit("Contact details", response_type=ContactInfo)             # flat dataclass
```